**Diagnosing a stdio MCP server that fails to start**

If the command given to the MCP Inspector CLI can't be spawned, or the server process quits before it answers, the explanation lies in the server's own stderr output. The CLI prints that output above the final JSON error line, so the lines preceding the envelope are the ones to read. The run ends with exit code `14` and the code `server_exited`. It applies to stdio runs like this one:

```bash
mcp-inspector --cli node build/index.js --method tools/list
```